Suppose an accountant needs to start receiving a company's Claude Team plan invoices alongside the current recipient. The company asks Anthropic's Support team to add another billing email address, and the account Owner has to be copied on that request. Replacing the existing invoice address goes through Support as well, and such changes need authorization from an organization Owner. Once the request is approved, all later invoices are delivered to the updated billing email address(es).